**Q: `disableAllHooks in managed settings` versus `only managed plugins and built-in plugins run`: are these the same refusal? Both block my Claude Code mod.**

They have different causes. Each appears in the debug log after `hooks module`, the mod's name, and `not loaded:`.

- `disableAllHooks in managed settings` means your organization has turned off hooks from installed plugins.
- `only managed plugins and built-in plugins run` has two possible causes. Either `allowManagedHooksOnly` is set, or `disableAllHooks` is set in a settings file other than managed settings.

The distinction tells you where to look. The first message points to your organization's managed settings. With the second, check whether `allowManagedHooksOnly` is set and whether a non-managed settings file contains `disableAllHooks`.